The `include_default` parameter of List Workspaces on Claude Platform controls whether the organization's default workspace appears in the results. The workspace is listed only when the request passes:

```
include_default=true
```

Without it, the default workspace is left out. Its `wrkspc_` ID is also available from API responses in the `anthropic-workspace-id` response header, and both Get Workspace and Update Workspace accept that ID, though Update Workspace rejects a new name for the default workspace.